# Handoff note: before you start CMEK on our Claude Platform on AWS organization

You are taking over the customer-managed encryption key (CMEK) setup, in which we create an AWS KMS key in our own AWS account and attach it to a workspace. Confirm these four things before writing any key policy.

**The procedure.** Look at the Claude Console sidebar for the words **Account managed by AWS**. If they appear, the Claude Platform on AWS steps are the right ones. If they are missing, stop and use "Set up CMEK with AWS KMS", which is a separate procedure.

**The organization.** CMEK has to be turned on for the organization. The Compliance API must also be on, and Anthropic must have approved the organization for Access Transparency. If the API is off or the approval is missing, Anthropic can refuse to attach the key.

**Your own access.** You need the **Admin** role in the Claude Console, and the IAM principal you sign in with needs `aws-external-anthropic:AssumeConsole`. To build the key, you need `kms:CreateKey` and `kms:PutKeyPolicy` in the AWS account that hosts the organization. Adding, viewing and attaching keys each require further IAM actions beyond these.

**The workspace.** Choose one that has no key attached, and rule out the Default Workspace, which can't be used. A freshly created workspace is the best choice. Anything a workspace already holds remains under Anthropic's key even after our key is attached, so an older workspace would keep its earlier data outside our key.